**Feeding an agent's result into Salesforce, a dashboard or alerts**

Suppose an agent writes a briefing line like `HEALTH: At-risk (despite strong usage)`. Someone at a terminal reads it easily, yet a CRM, dashboard or alerting tool has trouble consuming it. What those systems can take is a field such as `"health": "at-risk"` inside JSON that Python's `json.loads()` parses directly. The Claude Agent SDK produces this through structured outputs, which validate the model's JSON against a developer-defined schema so it can go straight into Salesforce or a similar destination.